**`max_tokens` as a request limit and as a stop reason**

In a Claude API request, `max_tokens` limits how much Claude can think and write. The same name appears in responses: a `stop_reason` of `max_tokens` means that Claude reached the limit set in the request. With structured outputs, where the reply is JSON that follows a schema, reaching the limit can leave the JSON cut off midway, and the API returns no error for it. The app should send the request again with a higher limit, for example 16000 after 4000.